Claude Code 2.1.86 included several changes that cut token and context use. The Read tool moved to a compact line-number format and began deduplicating re-reads of unchanged content. Files mentioned with `@` stopped having their raw string content JSON-escaped, which lowered token overhead. Skill descriptions in the `/skills` listing were capped at 250 characters, and the `/skills` menu was changed to sort alphabetically for easier scanning.